**How to start a model audit with `debug-model`**

These steps apply to the `debug-model` slash command, which belongs to the financial-analysis vertical plugin in Anthropic's anthropics/financial-services repository on GitHub (Claude for Financial Services). The command exists to debug a financial model and audit it for errors.

**Step 1. Check what the command takes.** The header of its file, `debug-model.md`, gives the purpose and the argument:

```
---
description: Debug and audit a financial model for errors
argument-hint: "[path to .xlsx model file]"
---
```

The `argument-hint` line shows that the input is a path, and that the path should lead to a model saved as an .xlsx file.

**Step 2. Decide whether to supply the path.** The command covers both cases in its last line: "If a file path is provided, use it. Otherwise ask the user for the model to review." A user who passes a path has Claude directed to that file. A user who passes nothing should expect a question, since Claude is told to request the model.

**Step 3. Know which skill does the audit.** The command has Claude load a skill called `audit-xls` with its scope set to **model**, and audit the specified financial model. The skill name and the scope are both written into the command file.

**Step 4. Verify the output.** According to the repository's README, every output is staged for human sign-off, and the user is responsible for verifying outputs and for compliance with the laws and regulations that apply to the firm.